**Background agents whose permission requests were refused without asking**

Dmitri automates dependency upgrades with the Claude Agent SDK for TypeScript, sending several agents to work in the background. On his older SDK version, any background agent that needed permission was denied automatically, and his approval dialog never opened. He coped by running that work in the foreground.

Version 0.3.186 changed this behavior. From that release, background agents forwarded permission prompts to `canUseTool`, the host's callback for deciding on tool calls, instead of auto-denying them. Stdin also stayed open while background tasks were running. The release added an `agent_id` field to `can_use_tool` control requests, which ties a permission request to an agent.

After upgrading to 0.3.186 or later, Dmitri moves the upgrades back to the background. His `canUseTool` logic now has to handle prompts from background agents, and `agent_id` on the control request tells the requests apart.